An account manager at a software company sometimes asks Claude about one renewal email, and that works without any extra tooling. Now his director wants to know what is happening across the entire customer base, with information spread over several company systems.

This second kind of question is what the Rippit plugin on the Claude marketplace is meant for. Rippit fits when a question needs more data than Claude can read on its own, for example every account, every conversation, or every record across a company's tools. Rippit gives Claude a data platform where such datasets are loaded and analyzed in bulk, with every row read. A single email does not call for it, but the director's question about all accounts does.